`UserProfileEnforcementAction`, in the Claude platform's User Profiles API, is a limit that Anthropic has placed on the entity a profile represents and has not yet resolved. It is discriminated by `type`, which is `restriction` or `ban`:

```
UserProfileEnforcementAction = UserProfileEnforcementActionRestriction or UserProfileEnforcementActionBan
```

More types may be added. A caller that meets a `type` it does not recognize should read it as `restriction`.